Setup automation for a ski-resort chatbot has stalled at its last step. The company's own encryption key already exists in its Anthropic organization, and the developer keeps scanning that key's SDK methods for one that links it to the production workspace.

The link is made from the workspace side. In the Admin API, a CMEK (customer-managed encryption key) external key is attached by updating the workspace and passing the key's `ekey_...` ID as `external_key_id`:

```python
client.beta.organization.workspaces.update(
    "<workspace-id>",
    external_key_id="ekey_...",
)
```

The first argument identifies the workspace that receives the key. The accessor the developer was searching, `client.beta.organization.external_keys`, offers `create` and `validate`, and attaching is not done there. This Python call needs an SDK release from August 26, 2026 or later, where the Admin API sits under `client.beta.organization`.